Claude Cowork became shared firm infrastructure at Airtree rather than just an individual productivity tool, according to Jackie Vullinghs, a Partner at the venture capital firm. Vullinghs told Anthropic that using Cowork across teams multiplied its value. The reason given was that Skills, which staff created to automate routine tasks, could be built by one person and then used by everyone.